The repository for a release-notes writer has a `scripts` folder of short Python files and little else. Its maintainer wants to measure how well Claude turns commit messages into readable notes, but she keeps postponing the work because she assumes it means adopting an evaluation framework first.

No framework is required. An eval of a Claude app consists of input examples, a runner that feeds each input to the app, and a way to grade each output. The runner is usually a plain Python script, which in her case would sit naturally among the others. In a different project it could be a CLI, a pytest suite, or whatever suits the stack.

`/claude-api build-eval` follows this approach: the assistant running it reads how the codebase is already structured and fits the eval into that structure without imposing a framework on it.